**Q: I've hearted a lot of artifacts and submitted a few of mine to Explore. Does any of that show up when I export my Claude data?**

It does. A Claude data export contains your Claude profile, your hearts, and a list of the artifacts you added, or asked to add, to your profile or to Explore. For every heart, the export records when you gave it. The link to the hearted artifact appears alongside it only if that artifact is still public, so some hearts may come without a link.